**Does the Compliance API matter for an Enterprise Frontier Safeguards workspace?**

*I thought the Compliance API was unrelated to EFS and I could sort it out after launch. Any harm in sending requests first?*

Yes, there is harm. For a workspace using Enterprise Frontier Safeguards (EFS, in beta on Claude Platform), verify that the Compliance API is on before you send requests, and leave it on from then on.

The reason is Transcripts, which Anthropic provides for your team to read. A request made during a period when the Compliance API is off gets no Transcript, which leaves your team unable to review that request later. Accepting the EFS terms turns the Compliance API on for your organization, but confirm the setting anyway as part of preparing the workspace.